Does a script need any credential code after its author has logged in from the terminal? A graduate student writing a literature-sorting tool in Python assumed that it did and started drafting a function to read a token from a file.

The function is unnecessary. Once `ant auth login` completes, the Claude SDK and the `ant` CLI (Claude Platform's command-line tool) both pick up the signed-in credentials automatically:

```bash
ant auth login
```

One exception matters. The automatic use of the sign-in holds only while the `ANTHROPIC_API_KEY` environment variable is not set. The SDK and the CLI read that variable on their own, so a key left over in the shell from an older lab project stops the sign-in from being used. The student should check that the variable is absent from the shell that runs the tool.